**`plugins/vertical-plugins/<vertical>/`**

`plugins/vertical-plugins/<vertical>/` is the folder for one vertical plugin in the anthropics/financial-services repository. A vertical plugin bundles skills, slash commands and data connectors for one area of financial services. Each such folder contains four items:

```
plugins/vertical-plugins/<vertical>/
├── .claude-plugin/plugin.json
├── commands/
├── skills/
└── .mcp.json
```

These are the plugin metadata file, a folder of commands, a folder of skill sources, and the `.mcp.json` file for the vertical's MCPs (Model Context Protocol connections).